**Seeing where a ticket classifier struggles**

Finding a classifier's weak spots is easier with a picture of which categories it mistakes for one another, such as whether Billing Disputes tickets are being predicted as Billing Inquiries. The Claude Cookbook guide "Classification with Claude" (May 19, 2024) draws that picture in Python with matplotlib. A reader finds the true label on the y-axis and the predicted label on the x-axis, and the cell where they meet shows the count. The function that renders it from a confusion matrix `cm` and the category list `labels` is `plot_confusion_matrix`.

```python
cm = confusion_matrix(y_true, y_pred, labels=labels)  # scikit-learn; true and predicted labels
plot_confusion_matrix(cm, labels)
```